Tomás, a junior engineer at a language-exchange startup, wrote the settings object that starts a video session in Zoom's ready-made interface. Nothing joins, and on an earlier attempt the controls on screen didn't match what the product manager had asked for.

The Zoom plugin's UI Toolkit runbook (in anthropics/knowledge-work-plugins) has a step called Confirm Basic Config for this. Three values must be present in the Zoom UI Toolkit config: `videoSDKJWT`, `sessionName` and `userName`. Tomás should check that each one is actually filled in when the join happens. The same step says to verify that the enabled features match the expected UI behavior, so he should compare the features he turned on with the controls he expects to see. The runbook's decision tree links bad session config to sessions that won't join.